Sessions are where work actually happens in Claude Managed Agents (beta). Each one is an agent instance running inside an environment, carrying out a specific task and generating outputs. Launching a session takes two references: one to the agent, which defines the model, system prompt, tools, MCP servers and skills, and one to the environment configuration, which sets whether it runs in a cloud or self-hosted sandbox.